**Q: Plan: leave the "delete branch" confirmation hanging so that nothing after it happens. Sound in Managed Agents?**

It isn't, in a Claude Managed Agents session with async tools (the beta feature in which scripts make the agent's tool calls). A pending confirmation holds that one call and gives you neither sequencing nor a block on the outcome.

Order first: if you allow a later call, it can start while the earlier "delete branch" call is still waiting. Then the goal: before you answer, the agent can reach the waiting call's goal in another way, so the branch could be gone even though the call you were watching never ran. Design for calls starting in any order, and don't count an unanswered prompt as protection for the result.